**Zoom Docs scopes in the Zoom plugin's classic OAuth reference**

The file `partner-built/zoom-plugin/skills/oauth/references/classic-scopes.md`, in the `anthropics/knowledge-work-plugins` GitHub repository, catalogs Zoom's classic OAuth scopes (named permissions) by category for the Zoom plugin for Claude. Its Docs category holds ten entries:

- `docs:delete`
- `docs:delete:admin`
- `docs:read:admin`
- `docs:write:admin`
- `docs_file_uploads:write`
- `docs_file_uploads:write:admin`
- `docs_import:read`
- `docs_import:read:admin`
- `docs_import:write`
- `docs_import:write:admin`

Each entry gives a short description and the APIs associated with that scope.